**Q: I keep hearing about an Anthropic course on AI for researchers. How long is it, and do I get a certificate or badge at the end?**

You're likely thinking of AI Fluency for Scientists, a course on Claude Academy that is currently in beta. It is a structured program that teaches you how to approach your work in an AI-fluent way. The course has 40 lessons and takes about 3 hours in total. It does not award a completion badge. What you leave with are the things you build along the way, including a workspace where Claude already knows your research and a benchmark for testing new models on your own tasks.